**Our infrastructure config refers to everything by ARN. What would the ARN look like for calling Claude on Amazon Bedrock?**

Use the ARN of the inference profile. On the `bedrock-runtime` endpoint you normally pass an inference profile ID (a routing prefix, a period, and the base model ID), and its full ARN is accepted in place of that ID:

```text
arn:aws:bedrock:{region}:{account-id}:inference-profile/{inference-profile-id}
```

Fill in your region and AWS account ID, and end with the complete inference profile ID, prefix included. For Claude Opus 5.6 with the `global` prefix in `us-west-2`, the result is:

```text
arn:aws:bedrock:us-west-2:{account-id}:inference-profile/global.anthropic.claude-opus-5-6
```